To try prompts for a screenplay-feedback app, a developer wrote two helper scripts. The first reads a draft scene from disk and splices it into a request. The second pipes the Claude API's reply through `jq` to keep a single field. She maintains both just to run quick tests.

The Anthropic CLI (`ant`) does both jobs itself. For the input side, she writes `@path`, an at sign followed by the file's location such as `@scene.txt`, and `ant` inlines that file's contents. This works in two places: a request body sent on stdin, and a structured flag value.

For the output side, she adds the `--transform` flag and gives it a GJSON path, an expression that names the fields to extract from the JSON response. The CLI returns those fields with no `jq` step.